**Q: We're auditing an old Go codebase. When did the Anthropic Go SDK pick up Opus 4.1, Sonnet 4.5, Sonnet 4.6 and the Mythos preview?**

Each model came in its own release of anthropic-sdk-go. Version 1.7.0 (2025-08-05) added `claude-opus-4-1-20250805`. Claude Sonnet 4.5 support followed in 1.13.0 (2025-09-29), `claude-sonnet-4-6` was released in 1.23.0 (2026-02-17), and `claude-mythos-preview` was added in 1.31.0 (2026-04-07).

Pay attention to 1.7.0 during your audit, because that release also removed older deprecated models from the SDK. Code written against a version before 1.7.0 may refer to models that were taken out there. Claude Opus 4.1 was itself marked as deprecated later, in version 1.47.0 (2026-06-05).